**Q: My notes say that anything on Google Cloud falls under Google's retention rules. A colleague insists the "Anthropic managed" flavor is different. Who's right?**

Your colleague is. With Claude Models on Google Cloud (Anthropic managed), Anthropic acts as the data processor, and the retention policy matches the one for the first-party Claude API. Zero data retention (ZDR), which keeps prompts and responses from being stored at rest after the response returns (apart from legal compliance or combating misuse), is available on request. HIPAA readiness is offered too, and it comes with requirements documented for this platform specifically, so check those first.

Your notes fit the other offering, Claude Models on Google Cloud (Google managed), where the cloud provider processes the data.